Priya reviews infrastructure changes for an open-source project whose builds run on GitHub Actions. A teammate's tidy-up script normalizes every stored web address by appending a trailing slash, and she asks whether the identity provider address registered with the Claude API can be treated that loosely. It cannot. In a Claude API federation issuer, the beta `BetaFederationIssuer` object that records an external OIDC identity provider the organization trusts, `issuer_url` must match the `iss` claim of the provider's JWT exactly. An issuer for GitHub Actions looks like this:

```json
{
  "name": "github-actions",
  "issuer_url": "https://token.actions.githubusercontent.com"
}
```

Priya compares the `issuer_url` value with the token's `iss` claim character by character and excludes that field from the script's normalization.